Three times this month, someone at a housing nonprofit has stopped Priya, the deputy director, in the hallway with the same borderline question about using Claude, and she has answered from memory each time. The example AI use policy in Claude Academy's nonprofit tutorial handles these requests with a middle tier called "ask first," placed between encouraged and not permitted. It covers work that is legitimate but higher-stakes and that usually only a few people or one team need, such as HR matters or preparing a response to an auditor.

Staff bring the use case to the named policy owner before starting. The two agree on guardrails together, and the decision gets written down so the next person doesn't have to ask again. The example text tells staff that most requests end in "yes, and here's how."